Students using a chemistry lab-report reviewer build up very long conversations, and now and then one question about an error calculation needs more reasoning than the rest. The developer fears that changing how hard the model works will discard everything cached so far.

A per-message effort change, which adjusts effort at the message level instead of in the request's top-level setting, fits this case. In Anthropic's October 20, 2026 test on Claude Fable 5.1, Claude Opus 5.5, Claude Sonnet 5.5, and Claude Haiku 5.5, a request with a per-message effort change read all 101,000 tokens of the conversation from the prompt cache and wrote none, exactly like an unchanged request.

The test used the Messages API with no tools, adaptive thinking, the 5-minute cache, a cache breakpoint on the system prompt, and automatic caching. Two conversations per model gave the same result.